A DevOps engineer's nightly job pages through a Workspace's roster and decides when to stop by counting: if a page holds fewer people than requested, it must be the last. The rule feels fragile, and a completely full page leaves the job guessing.

The Claude API states the answer outright. In the List Workspace Members response, the boolean `has_more` indicates whether there are more results in the requested page direction. When it is `true`, the job requests another page; when it is `false`, the job stops.

Direction matters when reading it. After a request that uses `after_id` to move forward, `has_more` refers to later results. After a request that uses `before_id` to move backward, it refers to earlier ones. His job moves forward, so it passes `last_id` as `after_id` for as long as `has_more` is `true`.